**Q: What's the right order of operations for starting a Claude Managed Agents run from code? I have my agent and environment IDs ready.**

Three steps, in this order:

1. Create the session (one run of the agent) with `sessions.create()`.
2. Open the session's event stream.
3. Send the kickoff event that starts the work.

The stream must already be open when the kickoff goes out. For the kickoff, pick one event and never both: `user.define_outcome` with a rubric is the default for a job with a single deliverable, and `user.message` suits conversational sessions. Scheduled agents skip the per-session kickoff: a deployment, made with `deployments.create()` using `schedule` and `initial_events`, creates the session on each firing.